A bookkeeping firm has a script in which Claude clicks through vendors' websites to collect invoices. It works through the Messages API with `browser_toolset_20260801`. The team now wants to rebuild its assistant on Claude Managed Agents and assumes that the same entry can be pasted across.

It cannot, at present. The browser use tool and the computer use tool (`computer_toolset_20260801`) are client toolsets, single entries that declare a fixed group of Anthropic-defined member tools which the application runs. They are Messages API tools and aren't currently available as agent tools in Claude Managed Agents.

Claude Managed Agents provides three other things: its own built-in agent toolset, MCP toolsets and custom tools. The firm can keep invoice collection on the Messages API, where the browser toolset is available, and plan the Managed Agents portion around those three kinds of tools.